A property manager in Vienna looks after several apartment buildings whose records sit in Chameleon Admin. She would like to type a plain question about a building or one of its controllers and get an answer, and she wants to be sure that asking cannot change anything in those records.

Chameleon Control, a plugin in the Claude marketplace, fits her case. It lets users ask Claude about the buildings, apartments and controllers they manage in Chameleon Admin. The plugin is read-only, so it serves for looking things up and does not make changes. One condition applies: it is for Chameleon customers in the European Union, which her company is. To start, she opens the Chameleon Control listing in the marketplace and chooses "Add to Claude".